A grant writer is preparing one large application over several weeks. Each time she sits down with an AI assistant, she has to explain the funder's format again and point to the same background documents. She wants a place where all of that stays put between sittings.

Projects in Claude Cowork are built for this. According to Anthropic's Claude Cowork product guide, Projects group related tasks into their own workspace. That workspace has four things that persist across sessions: files, context, instructions and memory. The grant writer can group the application's tasks, such as the narrative and the budget, into one Project. The background files and the formatting instructions belong to that workspace, so they are still there when she starts a later session.